The shared build server for a weather-briefing service loads every secret into every job. A developer adds an admin token there so a script can register the team's own encryption key with Claude Platform, then notices that the requests still carry the service's everyday API key.

This comes from credential precedence. When `ANTHROPIC_AUTH_TOKEN` and `ANTHROPIC_API_KEY` are both set, the SDK and the `ant` CLI send the API key. The Admin API calls for a customer-managed encryption key (CMEK) need an access token with the `org:admin` scope, so the job has to set the token and clear the key:

```bash
export ANTHROPIC_AUTH_TOKEN="<access-token>"
unset ANTHROPIC_API_KEY
```

With that environment, the Python SDK client is created without arguments, as `client = anthropic.Anthropic()`, and is used for the create, validate, and attach calls. Claude Enterprise, Claude Platform on AWS, and Claude Models on Google Cloud (Anthropic managed) have their own CMEK setup steps.